Daniel is the Owner of his company's Enterprise organization. Several hardware engineers have written to him with the same complaint: they want Claude to operate an instrument control panel that has only a graphical interface, and nothing in their terminals allows it. All of them run up-to-date Claude Code on macOS 14 or newer.

The missing step is Daniel's. The engineers are asking for computer use, which lets Claude open apps, click, type and see the screen, and which is in public beta for Team and Enterprise plans. On those plans, an Owner must turn on computer use for the organization before the `computer-use` server appears in the Claude Code CLI's `/mcp` list. After he does, each engineer starts a new session, on Claude Code v2.1.336 or later, and enables `computer-use`, which is off by default.